The head brewer at a craft brewery wants the final word before an agent runs certain steps on the batch records. The PHP app already detects that a step is on hold and now has to deliver the verdict. In Claude Managed Agents, a paused tool call (an `agent.tool_use` or `agent.mcp_tool_use` event with `evaluatedPermission === 'ask'`) is answered with a tool confirmation event:

```php
use Anthropic\Beta\Sessions\Events\ManagedAgentsUserToolConfirmationEventParams;

$client->beta->sessions->events->send(
    $session->id,
    events: [
        ManagedAgentsUserToolConfirmationEventParams::with(
            result: approve($event) ? 'allow' : 'deny',
            toolUseID: $event->id,
        ),
    ],
);
```

`toolUseID` is the ID of the paused event. `approve()` is the developer's own function, which asks a person or applies a rule. For unattended overnight runs it should lead to `deny`, and it should never allow every paused call. This form needs PHP SDK 1.0.0 or later; earlier versions require a `type:` argument on most `::with()` calls.